**Q: If I delete a conversation, does Claude's memory of it go too, and how fast? My organization is on legacy memory.**

Yes. In Claude's legacy memory experience, still used by a small number of Team and Enterprise organizations, deleted conversations are removed from the memory synthesis, the summary of key insights that Claude builds from your chat history. Memory is updated within 24 hours when conversations are created, modified or deleted, so the change may not show immediately.

Legacy memory is retained in accordance with existing chat data retention policies. All memory data is included in data exports, and Enterprise data retention policies apply to chat search and to incognito chats.